**Writing error handling for EFS bucket attach. Which storage failures can I fix and resend myself?**

Branch on `error.details.error_code` from the Admin API. For Enterprise Frontier Safeguards (EFS, beta), `storage_not_attachable` means that your bucket isn't activated, or that `external_storage_id` doesn't name External Storage (Anthropic's record of a bucket) in your organization. Activate the bucket or correct the ID, then resend. If the `message` gives another reason, contact your Anthropic account team.

With `storage_verification_failed`, do what `error.details.failed_checks` says, and contact the account team before you register another bucket.

A request that fails with one of the documented attach error codes, these two included, changes nothing unless its `message` lists changes that were saved.